An @-mention in Claude Code points Claude at a path in the repository by placing `@` in front of that path in the prompt. It works on a directory as well as on a single file. Mentioning `@src/components/` and asking which components are missing tests is a directory example. A file example looks like this:

```
The test in @tests/scheduler.test.ts is flaky — figure out why.
```